**Three routes to a verified address in a Claude sign-in**

An app using signing in with Claude (in beta) learns that an address is verified in three situations. Anthropic emailed a sign-in link or code there and the person used it; Google was the sign-in method and reports the address as verified; or the person used their organization's SSO with an address on a domain verified for that organization. With the `email` scope requested, the sign-in's ID token then has `email_verified` set to `true`. No `false` value is ever sent, so a missing claim at sign-in counts as unverified.